**Disabled rows and the Other domain badge when importing MCP servers**

A disabled row with a reason attached, seen during a Server Card import in the MCP Inspector web client (since 2.21.0), is an entry whose card failed to fetch or validate. An **Other domain** badge means the row's **Listed by** and **Hosted by** origins don't match. A list shorter than the catalog can come from duplicates, since entries for one remote URL collapse into a single row. Pressing **Continue** moves to the following step without opening a connection. This screen, where one server is selected, is the AI Catalog picker.